Which number fits a browsing agent's per-request overhead, 6,670 or 6,610? The model decides. Claude Sonnet 5 takes about 6,670 input tokens, the remaining supported models take about 6,610, and about 6,600 serves as a round figure for either. The tool use system prompt is already inside these totals, as are the member tool definitions. They describe a request that declares `browser_toolset_20260801`, Claude's browser use toolset, with its default members.